Every morning a Go job at a ski resort produces a PDF of snow conditions, and staff ask Claude about it through the day. The developer wants each report usable for 24 hours and wants to log the moment it lapses.

The Files API in the Anthropic Go SDK (1.65.0 or later, no beta header) does this with the `ExpiresInSeconds` field, whose value is wrapped in `anthropic.Int`. One day is 86,400 seconds, counted from the upload.

```go
report, err := os.Open("report.pdf")
if err != nil {
    log.Fatal(err)
}
defer report.Close()

temporary, err := client.Files.Upload(ctx, anthropic.FileUploadParams{
    File:             anthropic.File(report, "report.pdf", "application/pdf"),
    ExpiresInSeconds: anthropic.Int(86400),
})
if err != nil {
    log.Fatal(err)
}
fmt.Println(temporary.ID, temporary.ExpiresAt)
```

The result carries both values the job needs to log: `temporary.ID` is the file ID for later message requests, and `temporary.ExpiresAt` is the expiry time.